**Four signals that mislead Managed Agents custom tool clients**

Custom tools in Claude Managed Agents are executed by your application, so misreading a signal can mean running, or failing to run, real code. Each item below looks like one thing and means another.

**A 200 on a confirmation.** It looks like permission to proceed. An interrupt can close a call while a person is still deciding, and the `user.tool_confirmation` for that closed call returns 200 anyway. A client whose whole logic is confirm, run, send `user.custom_tool_result` ends up executing the closed call.

**A confirmation in the history.** Finding one in `events.list()` looks like proof of an answer. It counts only when it has a `processed_at`.

**An update that succeeds quietly.** It looks as if only the edited fields changed. Updates replace `tools`, and a custom tool sent without its `permission_policy` drops back to the default, `always_allow`, silently. Resend the policy. A related false signal is a difference between your definition and what a read returns: reads can contain fields and defaults you never sent, so judge the need for an update by the fields you set yourself.

**A runner that does nothing.** After an upgrade, the SDKs' session tool runner (available in Python, TypeScript and Go to run custom tool calls for you) or the environment worker may appear stuck on a call. In the latest SDK release, this is the intended handling of a call whose `evaluated_permission` is `ask`: it is held until your code sends the `user.tool_confirmation`. The types for the new permission fields need that same release.